**Q: Zoom Meeting SDK on Windows, C++. JWT is valid, auth still times out. Why?**

Check whether the application runs a Windows message loop. According to the `zoom-meeting-sdk-windows` skill in the partner-built Zoom plugin (Anthropic's knowledge-work-plugins repository), a missing loop manifests as an "authentication timeout" even with a valid JWT. The SDK delivers its callbacks through the Windows message pump, so without the loop they sit in a queue and never fire. For that reason the skill sends two different complaints, "Authentication times out" and "Callbacks never fire", to the same document: its Windows Message Loop troubleshooting guide at `troubleshooting/windows-message-loop.md`.